**Three forced tool calls, three replacements**

A property listings site moves to a Claude model that doesn't support forced tool use, meaning the Claude API rejects `tool_choice` types `any` and `tool` with a 400 error. The developer finds three places where the code forced a call, each for a different reason. All three switch to:

```json
{
  "tool_choice": {"type": "auto"}
}
```

The rest of the change depends on the goal:

- **The search feature needs Claude to use the listings tool.** The request asks for the tool in a `user` message, and the code checks that Claude calls it.
- **The viewing scheduler needs tool inputs that match its schema.** Strict tool use keeps the inputs schema-valid.
- **The summary page forced a dummy tool only to get JSON back.** Structured outputs fit here, since they return the response itself in a fixed JSON shape.